**My synchronous Claude script works fine, but I dread converting it to async. Presumably I have to relearn all the request parameters?**

No relearning is involved. The Anthropic Python SDK's async client, `AsyncAnthropic`, replaces `Anthropic`, and `messages.create` accepts the same arguments as before. You swap the class, add `await`, move the call into a coroutine and start it with `asyncio.run`:

```python
import asyncio
from anthropic import AsyncAnthropic

client = AsyncAnthropic()


async def main() -> None:
    message = await client.messages.create(
        max_tokens=1024,
        messages=[{"role": "user", "content": "Hello, Claude"}],
        model="claude-opus-5-6",
    )
    print(message.content)


asyncio.run(main())
```

Your `max_tokens`, `messages` and `model` values carry over from the synchronous version untouched.